**An attestation older than any activity for its control**

You may find a Security posture attestation that is older than the first feed activity naming the same security control. In rare cases you may also find a change for which no activity exists. Both situations have the same explanation: some Security posture changes go unrecorded by the Compliance API's Activity Feed, so the events you store from it can be an incomplete account.